**I keep my system prompt static and refresh an environment header in the first user message instead. Why is Claude's preserved thinking still failing?**

The opening message is part of the history that must stay unchanged before a replayed `thinking` block. Rebuilding it from live state, such as environment, instructions or a session date, gives the Claude API prefix break `first_message_rewritten`. Its kind is `blocks_modified` or `blocks_removed`, and `system` often appears in `sections` as well. Moving text out of a running conversation's opening message is the same break.

Announce the context once and freeze it. When something changes, append a message that describes the delta. A file or stored memory your user wouldn't expect Claude to trust belongs only in a `tool_result` block, from its first version on.